**Q: I've got thousands of passages to embed with Voyage. I assume I can just hand over the whole list in one call?**

Not in a single call. The embeddings guide in Anthropic's Claude Cookbooks states, as the limits current when it was written, that the list of texts sent to Voyage AI can hold at most 128 items. There is also a cap on the total number of tokens in the list, and it depends on the model: at most 320K tokens for `voyage-2` and 120K tokens for `voyage-code-2`. The guide gives the same limits for both ways of calling Voyage, namely the `texts` argument of the Python `embed()` method and the `input` field of the HTTP API.